Solo marketers and small teams with no data specialist gained capabilities equal to those of other customers, and teams moved from weekly to daily optimization. Click-through drops were caught by anomaly alerts ahead of any client question, while pacing checks were delivered to Slack each day. These are observations that Supermetrics made about its own customer base, as recorded in Anthropic's case study, and they concern customers using the Supermetrics Claude connector.